A developer who wants Claude Opus 5.5 among the models that retry a refused Claude Opus 5.6 request can add `claude-opus-5-5` to their own list of fallback models. This applies to server-side fallback, which is in beta on supporting platforms. A developer who prefers not to keep a list can let the refusal's category determine the model, accepting that certain categories map to none. That second behavior is what `fallbacks: "default"` selects.